A non-lawyer who needs a legal professional to review an AI use case decision is pointed to a regulator's referral service as the quickest place to begin. In England & Wales that is the SRA or Bar Standards Board; in Scotland, NI, Ireland, Canada and Australia it is the Law Society; in the US it is the state bar; elsewhere it is the local equivalent. This pointer appears in both attorney-review gates, for APPROVED and NOT APPROVED results, of the use-case-triage skill in the ai-governance-legal plugin (anthropics/claude-for-legal).